Which call, and yes or no: a Claude Managed Agents session needs both answers from a client that settles a paused tool call. Java code maps its true-or-false decision to an allow or deny result, pairs it with the call's ID, wraps the event in `EventSendParams`, and sends it to the session. The Anthropic Java SDK beta class that carries the pair is `BetaManagedAgentsUserToolConfirmationEventParams`.

```java
client.beta().sessions().events().send(session.id(), EventSendParams.builder()
    .addEvent(BetaManagedAgentsUserToolConfirmationEventParams.builder()
        .toolUseId(toolUseId) // ID of the paused call
        .result(allow
            ? BetaManagedAgentsUserToolConfirmationEventParams.Result.ALLOW
            : BetaManagedAgentsUserToolConfirmationEventParams.Result.DENY)
        .build())
    .build());
```